Dana, new to sales operations, received a neat account summary from Claude and was about to paste it into the team channel. One renewal date looked odd, and she had no way to tell where it came from.

Any result from Claude should be read and evaluated before it is used or shared, and two requests make that review practical. Asking Claude to cite its sources lets Dana trace each point back to the email thread or record behind it. Asking Claude to state its assumptions shows her where it may have been missing context. Both can go into the original message, for example by asking for the report and pull date in every footer and a closing slide of assumptions. Anthropic's AI Fluency course has a name for this kind of evaluation: discernment.